**Which object holds the working directory and path policy?**

Tools that run on your own worker in Claude Managed Agents (beta) need an execution context: a directory to work in, rules about which paths the file tools may touch, and possibly the session's skills fetched to disk. Those path rules should not be mistaken for isolation, since a `bash` command is not bound by them and they guard only the file tools. In the Python, TypeScript and Go SDK helpers for self-hosted environments, the object that supplies this context is `AgentToolContext`.